"Already on the first page" and "this endpoint can't go backward" are separate conditions in Claude Managed Agents (beta), and list responses report them differently. The first shows up as an explicit `null`, currently only from `GET /v1/sessions`, the one endpoint with backward pagination. The second shows up as the field being absent from the response. The field in question is `prev_page`, and this Python check on a parsed JSON `body` tells the cases apart:

```python
supports_backward = "prev_page" in body
on_first_page = supports_backward and body["prev_page"] is None
```